**We're done with customer-owned storage. OK to revoke Anthropic's access today?**

*All our workspaces are coming off the S3 bucket we used for Enterprise Frontier Safeguards, and I'd like to close the ticket.*

Keep the ticket open. In EFS (beta), the same rule applies whether you stop using an Amazon S3 bucket or move to a new one. Keep the old bucket, along with Anthropic's access to it, until both of these are true:

- Everything in the bucket is past the retention period.
- The bucket is no longer listed under **Storage destinations**, on the Data retention page of the Claude Console with **Organization** selected.

Don't expect an empty bucket at that point, because some objects stay in it afterward.